**My parser only keeps the `data:` lines from Claude's stream. Am I throwing away the event name?**

You still have it. Each Server-Sent Event from a streaming Claude Messages API call (`"stream": true`) is a pair of lines: an `event:` line with the name, and a `data:` line holding JSON. The JSON's `type` field repeats the name, so either line identifies the event. The final event shows the pattern at its smallest:

```
event: message_stop
data: {"type":"message_stop"}
```

Read the top-level `type`, because nested objects have their own. The first event, `message_start`, wraps a `message` object whose `id` has the form `msg_...` and whose `type` is `"message"`:

```
event: message_start
data: {"type":"message_start","message":{"id":"msg_...","type":"message",...}}
```